The Prior Authorization Review skill in the anthropics/healthcare repository recognizes a notification letter template only when the file name carries a decision type keyword, meaning a word that signals approval, denial or pend. These names are recognized:

- `medicare_approval_letter.txt`
- `commercial_denial_template.txt`
- `medicaid_pend_notification.txt`
- `approval.txt`
- `deny_letter.txt`

The names `notification.txt` and `template.txt` are not recognized, since neither includes such a keyword.